Imagine a heavy job on Claude Platform on AWS that crosses the organization's monthly threshold partway through its run. Requests may continue to succeed for a while, since spend, which is computed at list prices, can trail actual usage by about 2 hours. The usage that gets through during that lag is still charged. This overshoot can occur with a usage tier's monthly spend cap and with an organization or workspace spend limit set by an admin.